An inventory-sync agent for a warehouse tool once wrote a supplier's access token into its saved notes. The note has since been overwritten, and the developer has the ID of the old snapshot containing the token. He is looking for the exact Python call that wipes that snapshot's text.

On Claude Managed Agents, saved notes live in memory stores (beta), and each snapshot is a memory version with an ID beginning `memver_`. The Python SDK's redact method takes the version ID as its first argument and the store ID as `memory_store_id`:

```python
client.beta.memory_stores.memory_versions.redact(
    version_id,
    memory_store_id=store.id,
)
```

Here `version_id` identifies the old snapshot and `store` is the memory store holding it. The call removes the content from that historical version while the record of who changed what, and when, stays in place. It works here because the snapshot is no longer the live memory's current head.